Elliot, a technical writer, keeps several Claude Code sessions open on one machine, running a version older than v2.1.299. One morning a new session starts with `commands path not found` on a row labeled `synced[0]`. He has never written a plugin manifest and doesn't know which path he is supposed to correct.

A row with a tag such as `synced[0]` is for a plugin synced from claude.ai. Before v2.1.299, the message could appear at startup on such a row when another Claude Code session on the same machine had updated the plugin moments before and moved its files.

Elliot has no path to edit in this case. Restarting Claude Code loads the plugin. Updating to v2.1.299 or later keeps the message from appearing for this reason.